Someone looking for a call that fetches one Zoom Phone outbound calling exception rule by its ID will not find it in the Zoom plugin's Phone inventory (Anthropic's knowledge-work-plugins repository), which lists no such GET. The ID-specific path, `outbound_calling/exception_rules/{exceptionRuleId}`, is listed only with PATCH for updating a rule and DELETE for removing it. Listing with GET and adding with POST both happen on `outbound_calling/exception_rules`. This arrangement holds for the account, site, user and common area levels alike.